If Claude's request already has a header that a matching credential also defines, the credential's header takes its place. Each such header is an object with a required `name` and a required, secret `value`, gathered in a list called `headers`. A credential can't list one name twice, and changing the capitalization doesn't make a name different. In the Claude Tag API (beta, Claude Enterprise organizations only), this header-adding Bundle credential type is `bearer`.